After the first summary of a homeowners' association rulebook, a resident asks for the next part. The developer wants this follow-up to reuse the long prompt and to be told if something shifted. With cache diagnostics on the Claude API, the second call in the Python SDK can keep `model`, `system` and `cache_control` unchanged, replay the history, and name the first response's `id`.

```python
import anthropic

client = anthropic.Anthropic()
SYSTEM = "You explain an association rulebook. <document>...</document>"

r1 = client.beta.messages.create(
    model="claude-opus-5-6",
    max_tokens=1024,
    cache_control={"type": "ephemeral"},
    system=SYSTEM,
    messages=[{"role": "user", "content": "Summarize section 1."}],
    diagnostics={"previous_message_id": None},
)

r2 = client.beta.messages.create(
    model="claude-opus-5-6",
    max_tokens=1024,
    cache_control={"type": "ephemeral"},
    system=SYSTEM,
    messages=[
        {"role": "user", "content": "Summarize section 1."},
        {"role": "assistant", "content": r1.content},
        {"role": "user", "content": "Now summarize section 2."},
    ],
    diagnostics={"previous_message_id": r1.id},
)
```

The API compares the two requests and puts the outcome in `r2.diagnostics`. The feature is stable, also on Claude Models on Google Cloud (Anthropic managed), though these calls go through `client.beta`.